A commercial cleaning company's owner opens her list of people to phone on Monday and wonders why a prospect she signed last month is no longer among the new inquiries. She keeps her sales records in Zoho CRM.

The shared CRM-of-record reference in Anthropic's Small Business plugin, in the knowledge-work-plugins repository, describes what happened. When Zoho CRM converts a lead, it turns that lead into three records: a Contact, an Account and a Deal. The original lead then leaves the open lead pool, which is the set of leads a skill draws on for a working list.

In Zoho, leads live in their own `Leads` module, separate from contacts. So her signed prospect has not vanished. The person, the company and the sale now sit in the Contact, Account and Deal records that the conversion produced.